# Why Claude for Manufacturing has an RFQ intake skill

Claude for Manufacturing is a plugin in Anthropic's GitHub repository anthropics/claude-plugins-official. Its twelve skills cover plant work such as quoting make-to-order jobs, writing nonconformances and 8Ds, diagnosing breakdowns and reporting the morning numbers. The README calls it a reference implementation: it is not actively maintained or monitored, it does not accept contributions, and it is provided AS IS, without warranty.

One of its skills, customer-inquiry-intake, handles incoming requests for quotation (RFQs). The skill exists because RFQs have no standard arrival format. Its reference file, arrival-formats.md, describes the extraction of RFQ details as mechanical, high-volume work that is currently done by the most expensive person in the department.

That file names five ways an RFQ turns up, and says an estimator might get all five in a single week:

1. A PDF drawing package with "can you do this?" in the email body.
2. A spreadsheet of line items with no drawings.
3. A customer portal export whose fields come in an unfamiliar order.
4. A phone photo of a marked-up print.
5. A forwarded email thread with the requirement buried several messages down.

Whatever the format, every extracted field records which file and which page it came from, so the estimator can verify a value without re-reading the package. The field `field_sources` is required, and the consumer of the extraction blocks on it. The skill's reasoning is that an estimator who cannot trace a number will re-derive all of the numbers, at which point the extraction has saved nobody anything.